**The three few-shot examples in "Text to SQL with Claude"**

The few-shot prompt in the Claude Cookbook guide "Text to SQL with Claude" (September 23, 2024) contains three example questions with SQL answers, written for a SQLite database with `employees` and `departments` tables. Each shows a different pattern: a JOIN with a WHERE filter, an aggregate over a join, and sorting with a limit.

```sql
-- List all employees in the HR department.
SELECT e.name FROM employees e JOIN departments d ON e.department_id = d.id WHERE d.name = 'HR';

-- What is the average salary of employees in the Engineering department?
SELECT AVG(e.salary) FROM employees e JOIN departments d ON e.department_id = d.id WHERE d.name = 'Engineering';

-- Who is the oldest employee?
SELECT name, age FROM employees ORDER BY age DESC LIMIT 1;
```